`claude_desktop_config.json` is where local MCP (Model Context Protocol) servers are configured in Claude Desktop. These servers are a separate mechanism from custom connectors, and unlike custom connectors, which connect from Anthropic's cloud, they do use your local network. Their reach is limited: they aren't available in claude.ai or in Cowork sessions that run in the cloud. A Cowork session running locally on your device can use them.